Prompts in the Model Context Protocol (MCP) are pre-built instruction templates that a server offers, and they are user-controlled. A prompt runs only after the user explicitly invokes it, and it is not triggered automatically. How the user invokes it is up to the application: the protocol gives implementers the freedom to design a prompt interface that feels natural inside their own product. This sets prompts apart from MCP tools, which the model controls, and MCP resources, which the application controls.